**How `cost_usd` is produced in hill-climbing**

`cost_usd` is the per-row cost figure in the `/claude-api hillclimb` workflow, which improves a Claude-powered app over repeated runs of a fixed eval. The eval runner doesn't compute it at all. When the full report viewer is on disk, the viewer derives it from each `results.jsonl` row's `model` and `usage`. Otherwise it is computed per row at reporting time from model prices, with cache writes charged at 1.25× the input price. The status table's `$/run` and `spend` figures come from this derivation.